**Broad class or exact cause? Two ways to identify a Claude API error in Rust**

How precisely a Rust program needs to recognize a failed Claude API call decides which check it uses. If the category is enough, such as knowing that the request was rate limited, compare the result of `kind()` with `ApiErrorKind::RateLimit`. If the program must react to one particular condition, such as an enforced spend limit being reached, read `error_code()` and compare it with `anthropic::error::ErrorCode::EnforcedSpendLimitReached`, wrapped as `Some(&...)`. The `anthropic` crate offers both methods on the API error carried by `CallError::Api`, so neither level requires reading the message text.